**`CLAUDE_CODE_SKIP_ANTHROPIC_GOOGLE_CLOUD_AUTH`**

`CLAUDE_CODE_SKIP_ANTHROPIC_GOOGLE_CLOUD_AUTH` is an optional Claude Code environment variable for Claude Models on Google Cloud (Anthropic managed), the Claude API that Anthropic runs through a Google Cloud project. With the value `1`, Claude Code sends no Google access token. It is meant for setups where a gateway attaches the Google credentials itself.